**Sandbox-excluded commands when the sandbox cannot run**

Sandbox-excluded commands are the ones that Claude Code's settings leave out of the sandbox. Version 2.1.309 (October 22, 2026) changed how they behave in one specific state: the sandbox is enabled but cannot run. In that state, an excluded command started asking before it writes to the paths on the sandbox's write list. The same release noted that the unsandboxed fallback is refused there.